# Security note: two paths an attacker could still use with an IP allowlist on

An IP allowlist (beta, for Claude Platform and Claude Enterprise organizations) makes a leaked API key or a stolen sign-in much harder to use, because covered requests must come from listed ranges. Two configuration choices each leave a path open.

**A shared proxy on the list.** The allowlist judges a request by its public IP address. Once the address of a shared proxy is listed, an attacker who holds a leaked key or a stolen sign-in could potentially send traffic through that proxy and use the credential.

**Settings access from any address.** The checkbox is named **Allow admins to access this settings page from any IP address** in the Claude Console and **Allow owners to access this settings page from any IP address** in claude.ai. With it selected, someone who compromises an admin's or owner's session could update the allowlist from a remote location.

Anthropic still recommends selecting that checkbox, because it lets an admin (in claude.ai, an owner) correct a bad list from wherever they are. Without it, recovery depends on an admin or owner getting onto a listed network. If none of them can reach the settings page, the remaining step is to ask Anthropic support (support.claude.com) to turn the allowlist off.

**Seeing edits afterward.** For an organization that has set up the Compliance API, the Activity Feed of that API records changes to the allowlist. Reviewing those records is how edits to the list can be audited.